Scrolling the Claude app on her phone, Aisha keeps passing a database migration session that she finished last week on her laptop. It clutters the list, and she wants it out of sight.

The session is there because Remote Control connected it: a connected local or SSH session from the Claude Desktop Code tab appears at claude.ai/code and in the Claude apps on devices signed in to the same claude.ai account. To hide a session that already appears on her other devices, Aisha archives it in Desktop. Desktop archives the session's Remote Control copy too, so it leaves the default session list on her phone and her other devices.